**Server-managed settings are a client-side control**

Server-managed settings let Owners of a Claude for Teams or Claude for Enterprise organization enforce Claude Code policy centrally, with clients fetching the configuration from Anthropic's servers. They operate as a client-side control and are not a security boundary. On an unmanaged device, a user can bypass them without having admin or sudo access.